**Which plans combine chat and Cowork**

On a Team or Enterprise plan, using chat and Claude Cowork in one conversation depends on a setting named **Chat and Cowork unified** being turned on. On a Pro, Max, or Ultra plan, the combined conversation is offered across the web, desktop, and mobile versions of Claude. In both cases the feature is called the unified Claude experience, and an individual account may not have it enabled yet even when others on its plan do.